**Q: I'm new to equity research. When the initiating-coverage skill finishes its valuation step, what will I have in front of me?**

Task 3 (Valuation Analysis) of the initiating-coverage skill, from the equity-research plugin in Anthropic's financial-services repository, produces a written analysis of 4-6 pages along with Excel tabs. The content covers a discounted cash flow (DCF) analysis with sensitivity tables, 5-10 comparable companies with a statistical summary, and precedent transactions if applicable. It also includes a valuation football field, which sets out the valuation ranges. The analysis states a price target, a BUY, HOLD or SELL recommendation, the upside as a percentage, and 3-5 key catalysts. The repository describes its outputs as draft analyst work product for review by a qualified professional, and says that nothing in it is investment advice.